# Runbook: taking over a Claude Tag Bundle from another team

Use this runbook when you inherit a Claude Tag Bundle and need to learn which outside-service credentials it holds. Bundle credentials let Claude call services that take an API key, a password or a private key. They also suit rotating secrets from a pipeline or secrets manager, auditing what a Bundle holds, and stopping Claude from using a credential. The Claude Tag API is in beta (header `experimental-claude-tag-2026-10-21`) for Claude Enterprise organizations only.

**1. Confirm access.** Beyond the general Claude Tag API prerequisites, put an Enterprise Admin API key in `ANTHROPIC_API_KEY`. Reading needs `read:claude_tag`, and changes need `write:claude_tag`. Find the Bundle's `capp_` ID.

**2. List the credentials** with the Python SDK. Iterating fetches further pages automatically.

```python
import anthropic

client = anthropic.Anthropic()
bundle = "capp_011CZkZjLP1cWxj5EtMmdgbq"

for credential in client.beta.organization.claude_tag.bundles.credentials.list(bundle):
    print(credential.id, credential.display_name, credential.read_only)
```

Results arrive newest first. Credentials that people added outside the API, such as in claude.ai, appear too.

**3. Set aside read-only entries.** Where `read_only` is `true` (`readOnly` in Java and PHP, `ReadOnly` in C# and Go), the API can't update or delete the credential. One example is a credential of a type that the API can't add.

**4. Inspect a single entry.** Pass its `apc_` ID first and the Bundle ID by keyword:

```python
credential = client.beta.organization.claude_tag.bundles.credentials.retrieve(
    "apc_01SvpyRQK3nN6eH9uhRA7n1q",
    bundle_id=bundle,
)
```

**5. Check attachments.** The Bundle must be attached to each Slack channel or workspace where Claude should use these credentials.